**Workflow run threads and archiving in Claude Managed Agents**

Workflow run threads are the session threads created by a workflow run, in which the Claude Managed Agents server executes a program written by the primary thread's agent. Managed Agents is in beta. These threads are archived by the server itself, so your client has no cleanup to do for them. While the run is open, the client is also unable to archive them. You can recognize them in a session's thread list because `workflow_run_id` is set on them and is `null` on every other thread.